A backend developer at a logistics firm works on an office network where all outbound traffic passes through a proxy. One of the MCP servers she has configured for Claude Code sits on a host that the proxy refuses, and every launch repeated the doomed connection attempt before moving on.

An update to Claude Code addresses this. Version 2.1.290, released on October 5, 2026, improved MCP startup behind a network proxy: a server that the proxy blocks with an HTTP 403 response was no longer retried three times. The improvement concerns the repeated attempts only, and it applies when the proxy's refusal is HTTP 403. The blocked server is still blocked.

She can see which version she has installed with this command:

```
claude --version
```

If it prints a version older than 2.1.290, updating brings the improved startup.